**Anthropic's Rust SDK: status, name and setup**

Anthropic's Rust SDK for the Claude API has beta status and is published on crates.io as `anthropic`. Setup consists of two commands:

```bash
cargo add anthropic
cargo add tokio --features macros,rt-multi-thread
```

The second command is there because the SDK's example request is asynchronous. It runs inside an async `main` function that is marked `#[tokio::main]` and returns `anthropic::Result<()>`.